Going back, going forward, reloading, and opening an address that passed your URL policy are four requests your browser backend must handle when it serves Claude's browser use tool through the Python SDK's beta toolset. The first three arrive as the strings `"back"`, `"forward"`, and `"reload"` in `input.url`. Anthropic's example driver hands the value to its backend unchanged and reports where the tab ended up, in two statements:

```python
page = self.backend.goto(input.url, input.tab_id)
return BetaBrowserNavigateResult(url=page.url, status=page.status, title=page.title)
```

Those statements are the body of the driver's `navigate` member.